A contractor tests the same Claude Code plugin at home and on the laptop her client issued. The scores differ, although the plugin and the test cases are identical on both machines.

Managed policy is one thing to check. `claude plugin eval` (Claude Code v2.1.269 or later) gives each run a temporary Claude Code configuration and leaves out personal and project configuration files. Managed settings, which an administrator deploys to the machine, are treated differently: their restrictions still apply inside a run. Results on a managed machine can therefore differ from results on an unmanaged one by that policy.

She should ask the client's administrator which restrictions are deployed on the laptop. When she wants to know whether a plugin change helped, comparing runs from the same machine removes that policy difference from the comparison.